**NaN in a widget after trimming columns**

NaN values can appear in an MCP app's chat widget when the server trims columns to save space and looks only at `field: "..."` keys in the rendering spec. If a `calculate` transform gives a column an alias, only the alias is listed under `field:`, and the column it is computed from is visible solely as `datum.X`. The fix is to collect `datum.X` and `datum['X']` references from expression strings as well. This warning comes from the payload-budgeting reference of the `build-mcp-app` skill in anthropics/claude-plugins-official's mcp-server-dev plugin.